**From chat window to whole site: Netomi's reasoning in stages**

**The starting point.** Netomi, a medium-sized North American software company that uses the Claude Platform, builds AI for large enterprises to help customers online. For years the product was a chat assistant on airline and retail websites, and only a small share of visitors ever reached it.

**The diagnosis.** Netomi President Justin Wexler argues that a chatbot is turn-based: it waits to be asked and works on a task. A traveler can spend twenty minutes comparing flights, connections and seats, then open a chatbot that begins as though none of that happened. Wexler's alternative is stream-based AI, which he calls scene-aware because it follows the experience and adapts it in real time.

**The obstacle.** Running a frontier model on each page view was not the answer. Founder and CEO Puneet Mehta said frontier latency and economics were not designed for continuous reasoning at web speed and scale. His example was one of the world's largest banks, with more than 10 billion website visits a year, to which Netomi was bringing its Agentic Digital Experience (ADX). Netomi optimized when and how a frontier model reasons, to avoid reprocessing the bank's entire business context at every change.

**The redesign.** Three new technologies came out of rethinking the architecture. The first, a stream-based agentic runtime, continually reads the customer's actions, the on-screen elements and their relationships, then adjusts content, offers and layout together.

**The resulting behavior.** During a visit, Wexler said, ADX applies multi-objective optimization, weighing an immediate purchase against returns, customer satisfaction and the longer-term relationship. In his hypothetical retailer, a regular buyer might get an easy reorder option, while a customer who just bought the item would see no prompt to repurchase.